A finance team lead at a manufacturing company looks after tools for a dozen colleagues. She wants everyone to have Anthropic's ready-made spreadsheet and slide workflows, and she dreads an installation chore every time a new one appears.

The Financial Analysis plugin answers both concerns. Anthropic's starter skills for Claude for Excel and Claude for PowerPoint are preloaded one-click workflows, such as auditing a model for formula errors or updating an existing deck with new data. They are also available through this plugin, which auto-installs on both add-ins.

Her worry about later additions is covered as well. According to Anthropic, new skills added to the Financial Analysis plugin are available without any additional setup. Installation of the plugin on the two add-ins is automatic, and a skill added to it afterward asks for no further step.